**My first Claude Code session finished its GUI task ten minutes ago, so the screen should be free. Why does computer use fail in my second session?**

Finishing the task doesn't free your computer. Computer use, the Claude Code CLI feature that lets Claude click, type, and view your macOS screen, is limited to one session at a time. A session acquires a lock the first time it performs a computer use action, and it keeps that lock until the session itself exits.

Your first session is idle but still open, so it remains the lock holder. The error in your second session names the session that has the lock. Exit that session first, then retry the computer use request in the second one.